**When a hook's scripts call `python3` or `jq` on a remote machine**

Scripts taken from a plugin often depend on other programs, and those programs have to be installed on the remote machine where Claude Desktop's SSH session runs Claude Code. After moving the plugin's hook into that machine's managed settings, go through the hook's command, the first line of each script and the body of each script. Wherever a program appears, write its full path, and pick a location that is outside users' folders.